**I heard the newest Claude API version rejects sampling settings, but surely that's only for the newest models? My app sends `top_k` and `top_p` to an older one.**

The model makes no difference. Claude API version `2026-10-21` removed three request parameters from the Messages API: `temperature`, `top_p`, and `top_k`. When a request uses that version and sends any one of them, it returns a 400 error on every model, older ones included.

So before your app starts sending `anthropic-version: 2026-10-21`, delete `top_k` and `top_p` from its request bodies, and search for `temperature` too. Look in shared defaults and wrapper functions as well as individual calls, since a single one of the three is enough to fail the request. The parameters are removed rather than ignored, so leave the fields out altogether.